An online store routes two kinds of work to Claude Opus 4.6: quick product-tagging jobs and difficult refund disputes. Tagging answers come back longer than needed, and the developer has been adding "be brief" to prompts to hold down token use.

The Claude API's effort parameter gives direct control here. It governs token usage by trading response thoroughness against efficiency, so tagging requests can lean toward efficiency while dispute requests lean toward thoroughness. Effort also replaces `budget_tokens` as the way to control thinking depth on new models.

Availability came in two steps. The effort parameter launched in beta for Claude Opus 4.5 on November 24, 2025. Since February 5, 2026, it needs no beta header and supports Claude Opus 4.6, so this store can use it on its requests without adding any opt-in header.